**Side by side: mounting a GitHub repository and changing it later (Claude Managed Agents, Java SDK)**

A GitHub repository in a Managed Agents session is handled at two moments. It is mounted while the session is being created, and it can be modified afterwards. The Java SDK uses different classes and entry points for each, all under `client.beta()`.

| | Mounting | Rotating the token |
|---|---|---|
| Session state | Being created | Already exists |
| Entry point | `client.beta().sessions().create(...)` | `client.beta().sessions().resources().update(...)` |
| Parameter class | `BetaManagedAgentsGitHubRepositoryResourceParams` | `ResourceUpdateParams` |
| Package | `com.anthropic.models.beta.sessions` | `com.anthropic.models.beta.sessions.resources` |

The right-hand column is the subject of the rest of this page. After creation, the repository is one of the session's *resources*, and calls that act on those resources are grouped under `client.beta().sessions().resources()`. Two of them matter here. `list(session.id())` returns the resources that the session has, and `update(resourceId, params)` changes one of them.

Replacing a repository's GitHub token is such a change. With `repoResourceId` holding the ID of the mounted repository, taken from the list result, the call is:

```java
client.beta().sessions().resources().update(repoResourceId, ResourceUpdateParams.builder()
    .sessionId(session.id())
    .authorizationToken("ghp_your_new_github_token")
    .build());
```

Compare where the session ID appears in the two resource calls. For `list`, it is the argument itself. For `update`, the leading argument is the resource ID, and the session ID moves into the builder as `.sessionId(session.id())`. Besides that session ID, this update carries the new token and nothing else; the repository's URL and mount path are left out.